**Decision guide: the eval hill-climb estimate is over budget**

You have priced a hill-climb, the loop that changes a Claude-powered app and reruns a fixed eval each round, and the user hesitates at the total. That total is `(N + 1) × R × $X` plus a usually small allowance for analysis turns. N counts rounds, the extra one is the baseline, R counts reps, and $X is the price of a single pass at one rep. Four levers can be offered, and each acts on a part of the formula.

| Lever | What it lowers |
|---|---|
| Fewer rounds | N |
| Fewer reps | R |
| A cheaper judge model, if the eval is model-graded | $X |
| Trimming to the discriminating cases | $X |

Trimming has a set procedure. Rank the cases by their cross-rep variance in the baseline run, keep the top K, and finish by running the full set on both the baseline and the winner to confirm the result.

Whichever lever the user picks, the loop by default runs the same case set in every round. Dropping cases quietly to fit the money is never acceptable. The rounds, reps and case count shown in the estimate must be the ones executed, and if a later change to reps or the data split lifts the total above the approved ceiling, say so before going on.

A cost-focused loop has one more saving. Before testing new prompt text, multiply its input tokens per request by requests per case and compare that with the predicted saving. A candidate that loses on paper needs no round.